**Writing a typed config class for Claude's automatic compaction. What is the full field list, with types and defaults?**

Threshold compaction in the Claude Messages API summarizes older context once a conversation gets large. It's in beta (header `compact-2026-01-12`), and you configure it as an entry in `context_management.edits`. The entry has four fields:

| Field | Type | Default |
| --- | --- | --- |
| `type` | string | Required, must be `"compact_20260112"` |
| `trigger` | object | `{"type": "input_tokens", "value": 150000}` |
| `pause_after_compaction` | boolean | `false` |
| `instructions` | string | `null` |

Make `type` the only mandatory field in your class. `trigger` decides when compaction starts, `pause_after_compaction` stops the API once the summary is generated, and `instructions` is a custom summarization prompt that fully replaces the default one.